Which hostnames and ports are involved, and how is a forward proxy set? For a team deploying the containers that let claude.ai reach private Model Context Protocol (MCP) servers on Claude Enterprise, those questions belong to the MCP tunnel stack's network requirements. Questions about chart values and proxy settings belong elsewhere, under the stack's configuration.